Automatic sign-ins to Jonas's helpdesk connector keep failing client authentication. His authorization server has a secret on file for Claude but never looks for it in the body of a token request. He considers dropping the secret check to get customers moving.

The sign-ins use Enterprise Managed Auth, the Claude Team and Enterprise feature in which Claude trades a signed identity assertion for an access token. The `client_id` in that request is the client Claude is registered under. For a Client ID Metadata Document, it is the document's URL.

Skipping the check is the wrong fix: if the client has a secret or key, the server should require it on this request. For a client secret, Jonas must accept `client_secret_post`, because Claude sends the secret in the request body. Separately, these sign-ins don't use a client ID and secret entered in the developer portal.